**Continuity or space?**

Two goals pull against each other in a long Claude API conversation with thinking. One is continuity of reasoning, which benefits from retaining `thinking` blocks produced in past assistant turns. The other is room in the context, which benefits from discarding those blocks sooner. Context editing, currently in beta, lets the developer set the balance between them through its thinking block clearing strategy, whose name is `clear_thinking_20251015`.